"We already tested that it can save things," says the engineer behind a film-shoot scheduling agent built on Claude. Before tuning began, he ran one check showing that the agent's memory was hooked up, and he sees no reason to keep counting memory writes afterward.

Those are two separate pieces of evidence in eval hill-climbing with `/claude-api hillclimb`. His early check is the wiring probe, done before the improvement loop starts, and it proves that the mechanism can work. The engagement rate is tracked in every round as its own column beside the score, here measuring how often the agent wrote to memory, and it proves that the mechanism did work in that round. A passing probe says nothing about round four. If round four's score shifts while the write rate holds still, noise or a harness artifact is the probable explanation.